**Q: A teammate points Claude Code at a different provider with an environment variable. Is our server-managed policy still in force for them?**

No. Configuring a third-party model provider bypasses server-managed settings, the policy that Claude for Teams and Claude for Enterprise organizations deliver to Claude Code from Anthropic's servers. Settings that cause this include:

- `CLAUDE_CODE_USE_BEDROCK`
- `CLAUDE_CODE_USE_MANTLE`
- `CLAUDE_CODE_USE_VERTEX`
- `CLAUDE_CODE_USE_FOUNDRY`
- `CLAUDE_CODE_USE_ANTHROPIC_AWS`
- a non-default `ANTHROPIC_BASE_URL`

If your teammate exported the variable in their shell, they can restore delivery by removing the export or by setting the variable to `""` in their user settings `env` block. To enforce policy without depending on users' shells, deliver it through endpoint-managed settings.